An async tool call on the Claude Messages API differs from an ordinary tool call in how many results it receives. The ordinary call gets exactly one result, and the conversation halts until that result arrives. The async call gets more than one: an early result saying that the work is still running, and a later one carrying the outcome. Because the early result arrives right away, the conversation continues while the tool runs. Async tools are available on select models, such as Claude Fable 5.1.